**I've been a PM for years, and I've heard that on Anthropic's product team the role moves toward making calls once Claude Cowork plugins are layered together. Is that how Anthropic describes it?**

Yes, that matches Anthropic's own account. In "How teams at Anthropic use Claude Cowork," the company puts it this way: "The PM's job shifts from gathering to deciding." The shift comes from stacking plugins in Claude Cowork, that is, using the productivity, data, sales and product plugins together in one session. Claude takes on the collection work of pulling usage numbers and surfacing relevant customer feedback, and it drafts the PRD (product requirements document) against the team's structure. What remains for Anthropic's product manager is the decision.